# Worked example: a monthly forecast for a news briefing service

A small company runs a daily briefing service on the Claude API with Claude Opus 5.6, whose base input price is $4 per million tokens. It uses two tools: web search, to find stories, and web fetch, to retrieve the content of chosen pages.

**Step 1: search fees.** Web search on the Claude API is priced at $10 USD per 1,000 searches. The team expects 20,000 searches a month and assumes that 400 will end in an error. Failed searches are not billed, which leaves 19,600 chargeable searches, or $196. The number of results has no effect on this line, because a search that returns one result and a search that returns many each count as a single use.

**Step 2: fetch fees.** This line is $0. Web fetch has no charge of its own, and the company pays only standard token costs for fetched content that enters the conversation context.

**Step 3: fetched tokens.** Typical sizes give a first estimate:

| Content | Tokens each | Count | Total tokens |
| --- | --- | --- | --- |
| Average webpage (10 kB) | about 2,500 | 5,000 | 12.5 million |
| Large documentation page (100 kB) | about 25,000 | 200 | 5 million |
| Research paper PDF (500 kB) | about 125,000 | 40 | 5 million |

Counting each item once at the base input price, 22.5 million tokens cost $90.

**Step 4: what is still missing.** The $196 covers only the per-search fee, and search-generated content is charged at standard token rates on top of it. Search results are input tokens while Claude continues searching inside one turn, and they remain input tokens in later turns of the conversation. The forecast therefore needs a further line for those tokens, plus lines for prompts and output.